A finance analyst has been asked whether Notion's Claude-powered AI features have saved other companies time or money, and she needs named examples with numbers. Anthropic's Notion case study reports three. Osaka Gas, a large enterprise, estimates a 35% reduction in time spent searching for information. Remote saves an estimated 10 minutes per search across 300 daily queries. At dbt Labs the saving is financial: over $35k annually, because Notion's functionality eliminated the need for separate AI tools. In her memo the analyst should mark the Osaka Gas and Remote figures as estimates, since both are reported that way. She can also sort them by type, with two measuring search time and the dbt Labs figure measuring spending on tools that were no longer needed.